# How to answer each tool call in a Claude async tool loop (Python)

This procedure follows Anthropic's example loop for async tools, which calls the Claude Messages API directly through the Python SDK with `claude-opus-5-6`. Here, `calls` holds the response's `tool_use` blocks, `running` tracks background calls, and `late_results` holds the final results of background calls that have already finished.

**1. Start slow tools and reply at once.** For `run_tests`, submit the work to a background thread, add it to `running`, and return a running result:

```python
{
    "type": "tool_result",
    "tool_use_id": tool_use_id,
    "content": f"Started the tests of {package}. They are still running.",
    "status": "running",
}
```

**2. Finish quick tools on the spot.** `list_packages` gets its final result, `"api, web"`, even while tests are in progress.

**3. Fail names that you don't recognize.**

```python
{
    "type": "tool_result",
    "tool_use_id": call.id,
    "content": f"Unknown tool: {call.name}",
    "status": "failed",
}
```

Collect the results of these three steps in `first_results`.

**4. Answer `wait` calls last.** `wait` is the tool that Claude calls to wait for background work. Skip it on the first pass and answer it after every new call has started. `held_seconds` is how long the loop left the wait call unanswered.

```python
if late_results:
    wait_answer = "A result arrived."
elif running:
    wait_answer = f"No news. The wait ended after {held_seconds} seconds."
else:
    wait_answer = "No call is running."
for call in calls:
    if call.name == "wait":
        first_results.append(
            {"type": "tool_result", "tool_use_id": call.id, "content": wait_answer}
        )
```

Because of this order, a test run that the same response started already counts as running when the wording is chosen.

**5. Send everything together.** Late results that are ready travel in the same `user` message as the answers. The list for that message is `[*first_results, *late_results]`, with the first results ahead of the late ones.